**Study notes: three things to look up before writing a Claude refusal detector**

A refusal detector is the code that notices when a safety classifier, one of Claude Platform's checks on requests and responses, has declined a request. In a plain Claude API call, it looks for `stop_reason` set to `refusal`. Three questions decide whether that is the whole job.

**1. Is the model on the supported list?** Refusals and fallback (retrying on another model) cover twelve models. Grouped by version:

- 5.6: `claude-opus-5-6`, `claude-sonnet-5-6`
- 5.5: `claude-opus-5-5`, `claude-sonnet-5-5`, `claude-haiku-5-5`
- 5.2: `claude-fable-5-2`, `claude-mythos-5-2`
- 5.1: `claude-fable-5-1`, `claude-mythos-5-1`
- 5: `claude-fable-5`, `claude-mythos-5`, `claude-opus-5`

**2. Is Resumable Messages turned on?** If so, a refusal has a different shape. The `content` array omits the block that was interrupted. The refusal can also return a token for resuming on another model, which takes the place of the fallback credit token (the one a hand-written retry redeems to avoid paying for a second cache write).

**3. Is the work running in Claude Managed Agents?** There the detector watches the idle event. A refusal brings the agent's turn to an end, and the session goes idle. The rule for counting the turn as refused is that the idle event's `stop_reason` or `stop_details` has the type `refusal`.

*Recall practice.* Name the one Haiku model on the list (`claude-haiku-5-5`). Say what is missing from `content` under Resumable Messages (the interrupted block). Name the Managed Agents event that reveals a refusal (the idle event).